**Spelling out format and steps for Claude**

*My prompt is just "process this support ticket". What should I add?*

State the output format, the constraints and the steps. Current Claude models, including Claude 4.6 and later models and Claude Haiku 4.5, respond well to clear, explicit instructions. When the order or completeness of steps matters, write them as sequential steps in a numbered list or bullet points:

```text
1. Summarize the ticket in one sentence.
2. Label it as billing, bug, or feature request.
3. Draft a reply of no more than 80 words.
```

This version tells Claude the sequence, the allowed labels and the length limit, none of which appear in your original line.